Editors at a news site use an assistant whose photo-archive and publishing functions arrive from MCP servers through the Claude API's MCP connector. The developer wants most of them kept out of the context window until needed, and goes looking for individual tool definitions to flag one by one.

The tool search tool fits the goal: Claude searches the catalog and loads only the tools it needs. The flag that holds a tool back is `defer_loading`, but for tools that come through the MCP connector it isn't set on individual tool definitions. It belongs on the server's `mcp_toolset` entry, in one of two places:

- `default_config`, set once, covers the whole server.
- `configs` sets it per tool.

For the photo archive, one setting in `default_config` defers everything that server offers. For the publishing server, `configs` allows choosing tool by tool. The search tool itself must never be deferred.